Cloud code execution and file creation is the Claude setting that must be on before Claude can make a design in Claude 3D Builds, the beta artifact type for physical objects on Pro, Max, and Ultra plans. The setting is turned on in Settings > Capabilities. In the updated Settings layout, the same setting carries the name Create and edit files.